Image pinning and log monitoring are ongoing duties for operators of an MCP tunnel stack on Claude Platform (research preview). Images should be pinned by SHA-256 digest and kept updated by tracking new releases of the tunnel proxy. Logs from the tunnel stack should be monitored, with alerts set on warnings, errors and unusual traffic patterns.